A store's records may show that refunds happened without showing why. In that case the report should state that refund reasons are unavailable, with no guess at customers' motives. This follows from a broader rule that an analysis of order patterns reports what the data shows and goes no further. Claude is given the rule by churn-signals.md, a reference file of the review-reputation skill in Anthropic's Small Business plugin.